**I'm building an internal model picker and want each entry to show what the model can handle. For Claude Haiku 5.5, can the app look that up itself?**

It can. The Models API lets an application query the limits and capabilities of Claude Haiku 5.5 programmatically, so your picker can fetch them instead of depending on text someone pasted in. The model's ID on the Claude API is `claude-haiku-5-5`.

As a reference while you build the screen, the published specifications for Claude Haiku 5.5 include a 1M token context window, a 128K token output limit on the synchronous Messages API, adaptive thinking, and text and image input with text output.